**Allow API keys to perform sensitive actions** is the Claude Console setting, on the Security page, that makes the exception for API keys. Only with it on can an API key manage admins through the Admin API, meaning invite an admin, grant the admin role, or change or remove an admin. A personal key or service account key also needs its linked account to be an admin. The setting carries a risk: someone who finds a leaked key can perform sensitive actions too.